An accountant helping a client research a social media stock types "Facebook" into a search for regulatory filings and can't find what he expects. He wants a dependable way to pull the latest report.

The workflow in the earnings-analysis skill, part of the earnings-reviewer plugin in Anthropic's anthropics/financial-services repository, advises searching SEC filings by ticker symbol. The reason is that a company's filing name may differ from its common name; the workflow's own example is "Meta Platforms, Inc." versus "Facebook." Searching by ticker finds filings reliably despite that mismatch.

Once the company is located, the workflow tells Claude to look for the most recent 10-Q, the quarterly filing, or the 10-K, the annual filing, when the quarter is Q4. It also names SEC EDGAR as a place to check the most recent filing date when an investor relations site is unclear.